Which models will answer without pausing to think first? A developer maintaining an internal gateway for a hotel chain keeps that answer in a hand-edited YAML file, and the file goes stale whenever a new Claude model ships. The Models API can replace it. On October 15, 2026, it gained the field `capabilities.thinking.types.between_tools`, which reports whether a model accepts this request setting:

```
thinking: {type: "between_tools"}
```

That setting turns off up-front thinking. The gateway can call `GET /v1/models` at startup to read the capability for every model at once, or call `GET /v1/models/{model_id}` to check a single model before routing traffic to it. It then sends the `between_tools` setting only to models whose entry says they accept it, and the YAML file can be deleted.